**Q: My agent ran through the Claude Agent SDK and the script has long since exited. Do I have to write another script just to undo its file edits?**

No. If the session had file checkpointing enabled and you saved two values, the Claude Code CLI can do the rewind. You need the session ID and the checkpoint UUID, which is the UUID of the user message for the prompt that started the turn. You also need the `claude` executable, which comes from installing Claude Code.

```bash
CLAUDE_CODE_ENABLE_SDK_FILE_CHECKPOINTING=true claude -p --resume <session-id> --rewind-files <checkpoint-uuid>
```

This is an alternative to the SDK methods `rewind_files()` (Python) and `rewindFiles()` (TypeScript). Checkpointing tracks changes made through the Write, Edit and NotebookEdit tools, and subagent edits aren't tracked.